A finance analyst is building a dashboard for her company's advertising and needs to know which columns belong under each kind of spending.

The campaign-plan skill in Anthropic's marketing plugin, from the knowledge-work-plugins repository, gives typical metrics for five paid channels:

- **Search ads**: CPC, CTR, conversion rate and CPA.
- **Social ads**: CPM, CPC, CTR, CPA and ROAS.
- **Display/programmatic**: impressions, CPM and view-through conversions.
- **Sponsored content**: engagement, leads and cost per lead.
- **Events/sponsorships**: leads, meetings and pipeline influenced.

CPC is cost per click, CTR is click-through rate, CPA is cost per acquisition, CPM is cost per thousand impressions and ROAS is return on ad spend. Because the lists differ, one set of columns will not cover everything. Search and social ads share CPC, CTR and CPA, while events share only leads with sponsored content.